**Customer use** marks the second organization that a company offering Enterprise Frontier Safeguards (EFS) on Claude Platform needs when its customer traffic includes protected health information (PHI). This organization carries only traffic without PHI and is separate from the company's internal organization. PHI traffic remains in the current organization, which doesn't get EFS. Create or link the second organization in the Verification Portal if the portal offers an organization for customer use; if it doesn't, ask your Anthropic account team. After accepting the terms, set up EFS and onboard customers in it.